**Q: Where in a Claude API federation rule can I see the conditions it checks?**

Look at the `match` object. A federation rule, which binds an external OIDC identity to Anthropic, evaluates its match conditions and mints an OAuth access token for the resolved target. In the response from the Get Federation Rule endpoint (`GET /v1/organizations/federation_rules/{federation_rule_id}`), `match` contains four fields: `audience`, `claims`, `condition` and `subject_prefix`. The `claims` field is a map of string values. With placeholder values, the object has this shape:

```json
"match": {
  "audience": "audience",
  "claims": {
    "foo": "string"
  },
  "condition": "condition",
  "subject_prefix": "subject_prefix"
}
```

The call needs an OAuth access token with the `org:admin` scope; Admin API keys are not accepted.